You open a Claude API span in your observability platform and find neither the prompt nor Claude's response. The cause might sit at the organization level: a HIPAA or FERPA data-handling restriction with Anthropic. That possibility is the one to look into when the OpenTelemetry destination, the registered OTLP endpoint that receives your spans, has already been configured for **Full content**.